# Troubleshooting: no Tab Context footer after sending `browser_state`

**Applies to:** Claude's browser use tool (`browser_toolset_20260801`) when your application handles the tool calls through the Messages API.

**Symptom:** A `tool_result` included a `browser_state` block (the inventory of open tabs), but the tab change didn't reach Claude through the `Tab Context` footer that the API normally appends to result text.

**Was the result image-only?** A `screenshot` result with no `text` block has nothing rendered for it, and the API doesn't remember that state either. The tab context turns up on the next result that has both text and a `browser_state` block. To deliver it immediately, put a brief text block beside the image:

```json
{ "type": "text", "text": "Screenshot captured." }
```

A download event is the one exception to the text requirement. When the block's `state_changes` reports a download, the API creates a text block for the download lines, one line per entry, and the footer follows them.

**Was the call `zoom`?** No `zoom` result gets a footer. Download lines still render there, because every kind of member result carries them, tab-management results included.

**Was `tabs` empty?** An empty list on a call with no `tab_id` input leaves no tab to name, so the footer is skipped.

**Did the state actually change?** The footer is deduplicated. Tab state identical to what was rendered earlier doesn't appear again, which is expected and is the reason that frequent blocks cost nothing.

**A fix to avoid:** Don't compose `Tab Context:` text in your executor to fill the gap. Keep sending the structured block and leave the rendering to the API.